The term progressive disclosure describes staged loading in Agent Skills, the packages of instructions and resources that extend Claude. Rather than spending context upfront on everything a Skill holds, Claude brings information in when it is needed. The approach depends on Skills being filesystem-based: they are directories in a virtual machine where Claude has filesystem access. A Skill can hold three types of content, and each type has its own loading time.